Editing a webhook and replacing its signing secret can be granted to different principals on Claude Platform on AWS. Edits through `POST /v1/webhooks/{id}` take the `UpdateWebhook` IAM action. Creation (`POST /v1/webhooks`), listing (`GET /v1/webhooks`), reading (`GET /v1/webhooks/{id}`) and deletion (`DELETE /v1/webhooks/{id}`) take `CreateWebhook`, `ListWebhooks`, `GetWebhook` and `DeleteWebhook`. None of those five covers `POST /v1/webhooks/{id}/regenerate_signing_secret`, which requires the dedicated action `RotateWebhookSecret`.